**How big will the agent's next request be?**

An AI agent's next Claude API request contains everything from the previous request plus the reply Claude just gave. Its approximate size is therefore what was sent last time plus what came back. Both numbers are in the latest response: read its `usage` field and add `input_tokens` to `output_tokens`. Developers using server-side compaction, the beta feature (header `compact-2026-09-04`) that replaces old messages with a summary, compute this rough total after every response to see whether the conversation is getting too big.